The data path of an MCP tunnel in Claude Enterprise has three hops:

1. From the member's app to Anthropic, over Anthropic's content delivery network (CDN), like any other Claude request or response.
2. From Anthropic to your proxy, crossing the CDN and arriving over the tunnel client's connection.
3. From your proxy to the Model Context Protocol (MCP) server, after the proxy decrypts the request and forwards it along a route.